Appliance repair instructions have to say exactly what they mean: which panel to remove first, which screw to leave alone. A developer generating troubleshooting guides for dishwashers with Claude learns that the model's text is marked as AI-generated and worries that the marking might swap a precise word for a vaguer one. She proposes a second editing pass whose only job is to undo any such damage.

That pass has nothing to fix. The marking she heard about is Anthropic's text watermark, which text from supported Claude models carries on supported platforms. The watermark doesn't change the meaning of Claude's output, and it doesn't change the quality or readability either. She can review the guides for accuracy the way she would review any draft, without treating the watermark as a cause of altered wording.